# Questions to Ask When Reviewing a Claude Code Plugin Before Distribution

These questions cover `.claude-plugin/plugin.json`, the manifest of a Claude Code plugin, and draw on the manifest reference in Anthropic's plugin-dev plugin.

**Which metadata does the recommended manifest carry?**
The example recommended for distribution includes `name`, `version`, `description`, `author` (with a name and an email), `homepage`, `repository`, `license` and `keywords`.

**Are any of the common validation mistakes present?**
Four are listed. `"My Plugin"` contains spaces and should be the kebab-case `"my-plugin"`. A version of `"1.0"` should be written as MAJOR.MINOR.PATCH, `"1.0.0"`. The absolute path `"/Users/name/commands"` should become `"./commands"`, and `"hooks/hooks.json"` needs its prefix, giving `"./hooks/hooks.json"`.

**Where do extra agents come from?**
The `agents` field names additional directories or files with agent definitions. Like `commands`, it takes a string or an array of strings, and its default is `["./agents"]`. Authors use it to group agents by specialization, to separate general-purpose from task-specific agents, or to load agents from plugin dependencies.

**Is the MCP server configuration in a suitable place?**
`mcpServers` is either a path to a JSON file, defaulting to `./.mcp.json`, or an inline object. A single inline server of under 20 lines suits a simple plugin. Complex plugins should use an external `.mcp.json`, and multiple servers always call for an external file.

**What does an inline server look like?**
The server's name is the key, and `command`, `args` and `env` sit beneath it:

```json
{
  "mcpServers": {
    "github": {
      "command": "node",
      "args": ["${CLAUDE_PLUGIN_ROOT}/servers/github-mcp.js"],
      "env": {
        "GITHUB_TOKEN": "${GITHUB_TOKEN}"
      }
    }
  }
}
```